# Decision guide: carrying Claude Agent SDK work to another host

The Claude Agent SDK writes each session, meaning the conversation history of an agent run, to a file on the machine where it ran. A CI worker, ephemeral container or serverless instance that did not create the session has no copy of it. There are three ways to continue the work there.

**Choose a session store when your own backend should hold transcripts.** Attach an adapter through `sessionStore` in TypeScript or `session_store` in Python. The SDK mirrors transcripts to the backend, and a second host can resume from them. One condition applies: the store's lookup key is derived from the working directory, so the resuming run needs a `cwd` that matches the one used by the original run.

**Choose to move the file when you can persist it between runs.** Save `~/.claude/projects/<encoded-cwd>/<session-id>.jsonl` after the first run. On the new host, restore it inside any directory under `~/.claude/projects/` before calling `resume`. Any directory works because Claude Code looks beyond the current project directory for the ID. Check versions first, since before Claude Code v2.1.223 the lookup covered only the current project directory and its git worktrees, and SDK versions that bundle an older CLI still search that way.

**Choose a fresh session when the next step needs only the outcome.** Store the analysis output, decisions or file diffs as application state, and include them in the prompt of a new session. This approach does not depend on resume, and it is often more robust than shipping transcript files between machines.

| Option | What travels | Condition |
| :- | :- | :- |
| Session store | Mirrored transcript | Matching `cwd` |
| Moved file | The `.jsonl` file | Restored before `resume`; lookup scope depends on CLI version |
| Fresh session | Selected results | The app captures them |